Allowing what you can't classify keeps enforcement running, whereas answering with an error produces webhook failures that trip the circuit breaker if they persist. For that reason an AI security server returns `{"action": "allow"}` for any frame whose top-level `type` is new to it. The catch is that a server lacking file frame rules will approve every file this way. In Inference hooks, offered only to Claude Enterprise organizations, the server update must therefore come before an Owner switches on **Check files**.